`rate_limit_error` (429), `api_error` (500) and `overloaded_error` (529) form the full set of Claude API errors that retry logic should cover. The 429 carries an exception. It is retryable when the cause is too many requests, and it is not retryable when the cause is a monthly spend cap. The remaining codes, 400, 401, 402, 403, 404 and 413, are not retryable.